**Q: Our analysts want every research answer cited a particular way. Where do rules like that go in a Claude Agent SDK agent?**

Put them in the system prompt, the standing instructions that specialize the agent's behavior. It can encode your research standards, preferred sources, citation format or output structure. Domains differ in what they require: financial analysis needs different rigor than tech news summaries. In Python, pass it as `system_prompt`:

```python
from claude_agent_sdk import ClaudeAgentOptions

RESEARCH_SYSTEM_PROMPT = """You are a research agent specialized in AI.
When providing research findings:
- Always include source URLs as citations
- Format citations as markdown links: [Source Title](URL)
- Group sources in a "Sources:" section at the end of your response"""

options = ClaudeAgentOptions(
    model="claude-opus-5-5",
    system_prompt=RESEARCH_SYSTEM_PROMPT,
    allowed_tools=["WebSearch"],
)
```